**No deltas to collect for `stdout`**

Code that waits for incremental chunks of a sandbox command's output will wait for nothing. When the Claude API streams a request using the code execution tool, `stdout`, `stderr` and `return_code` are all present the moment the result block opens. The handler reads them there and matches `tool_use_id` against the `id` of the `server_tool_use` block seen earlier. The event to handle is `content_block_start`:

```sse
event: content_block_start
data: {"type": "content_block_start", "index": 2, "content_block": {"type": "bash_code_execution_tool_result", "tool_use_id": "srvtoolu_xyz789", "content": {"type": "bash_code_execution_result", "stdout": "   A  B  C\n0  1  2  3\n1  4  5  6", "stderr": "", "return_code": 0, "content": []}}}
```